`notion` is the name that the Field monitor agent in Claude Managed Agents gives its MCP server. The declaration under `mcp_servers` has `type: url` and points to `https://mcp.notion.com/mcp`. The same name appears again in `tools`, where an `mcp_toolset` entry uses `mcp_server_name: notion` to refer back to the declared server. Both pieces are in the frontmatter of `agent.md`:

```yaml
mcp_servers:
  - name: notion
    type: url
    url: https://mcp.notion.com/mcp
tools:
  - type: agent_toolset_20260401
  - type: mcp_toolset
    mcp_server_name: notion
```